The closing sentence of an `error`-mode 400 usually names the first changed path in a Claude Messages API request whose replayed thinking block failed the preserved-thinking check:

```text
Content that preceded this block when it was created is missing from this request, starting at `messages.2`.
```

Code with no access to response headers gets its diagnosis this way, after setting `prefix_mismatch_behavior` to `"error"` under the beta header `thinking-binding-controls-2026-08-01`. The wording differs with the kind of edit, and some messages lack the sentence altogether.